# Lab exercise: what to settle before you press submit

A Message Batch is a set of Messages requests that Claude Platform's Message Batches API processes asynchronously. After submission it is frozen: no edit or update is possible. A correction means canceling the batch and submitting a new one, and the cancellation might not take immediate effect. This exercise practices the checks that belong before submission, using a job that summarizes a large archive of articles.

**Step 1: remove unsupported settings.** Search your request builder for `stream`, `speed`, `fallbacks`, `server_timeout_minutes` and `max_tokens: 0`. None of these is supported in a batch, and async tools aren't available either. Nearly every other Messages API feature can stay, most beta features included.

**Step 2: dry run one request.** Send a single request of the same shape to the Messages API. This is the recommended way to avoid validation errors, and it exposes a malformed shape before you copy it across the archive.

**Step 3: assign identifiers.** Each request needs a `custom_id` that no other request in the batch shares. Results can come back in any order, so the `custom_id` is how you pair a summary with its article. A value such as `article-20417` tells you more than a random string does.

**Step 4: decide on the split.** Consider breaking a very large dataset into multiple batches, which are easier to manage. For the archive, one batch per publication year is a reasonable cut.

**Check your understanding.** You find a typo in the prompt ten minutes after submitting. Can you patch it? No: cancel the batch, fix the prompt and submit a replacement.